**I'm writing error handling for Claude's thinking titles beta. If the request is misconfigured, the API always throws, so catching 400s covers it. Correct?**

Catching 400s covers only part of it. Thinking titles, the status lines that the Messages API streams when `thinking.display` is `"titles"`, have a loud failure and a quiet one. The loud one happens when you set `"titles"` without the `thinking-display-titles-2026-12-01` beta header: the API returns a 400 error. The quiet one happens when a request can't get titles, for instance because it doesn't stream. In that case the API treats `"titles"` as if you had sent `"omitted"`, and no titles arrive. Your code should check that these calls stream, since your 400 handler won't flag that mistake.